A program that builds content in memory may hold only a `Buffer` or a `Uint8Array` when it is time to upload to the Claude API. In the Anthropic TypeScript SDK, those bytes are first turned into an upload and then passed as the `file` parameter of `client.files.upload()`. Read streams from `fs.createReadStream()` can be prepared in the same way. The helper that does the job, and that has to be awaited, is `toFile`, a named export of `@anthropic-ai/sdk`.

```typescript
import Anthropic, { toFile } from "@anthropic-ai/sdk";

const client = new Anthropic();

await client.files.upload({
  file: await toFile(Buffer.from("my bytes"), "file", { type: "text/plain" })
});
await client.files.upload({
  file: await toFile(new Uint8Array([0, 1, 2]), "file", { type: "text/plain" })
});
```